Claude Tag, a Slack-based AI agent, handled part of its own rollout at Carvana: the migration off an old chatbot. Anthropic's case study says a member of the Pathfinders, Carvana's internal testing group, pointed it at the outgoing bot with a single instruction: "Watch all of the answers from that chatbot, which has skills to do the work, and pick up all the things you need to pick up in order to replace it." Claude Tag spent a week or two working through the old bot's output, and the team switched over soon after.